Claude Fable 5.1's launch pricing set a separate rate for each kind of token, in USD per million tokens:

- Input: $10
- Prompt cache write, 5-minute duration: $12.50
- Prompt cache write, 1-hour duration: $20
- Prompt cache read: $0.25
- Output: $50

Anthropic priced its August 2026 cache duration measurements on the model's launch snapshot at these rates. The cache read figure belongs to Claude Fable 5.1 and does not hold for every Claude model.